**Q: The host list on a rule-created event doesn't look like what our admin typed: different case, and it seems shorter. Is the Compliance API showing the full configuration?**

Both differences can be normal. In the `ccr_agent_proxy_rule_created` activity from `GET /v1/compliance/activities`, the optional `hosts` array lists the host name patterns that the agent proxy rule matches in canonical form. That means lowercase, with internationalized names in their ASCII encoding, for example `"api.example.com"` or `"*.example.com"`.

The array also holds at most 100 entries. When the configured set is larger, the boolean `hosts_truncated` is `true` and some patterns are omitted. The `ports_truncated` boolean does the same job for the `ports` list, flagging that it was capped and leaves out some configured ports.